**How can my PHP handler tell that an incoming Claude Managed Agents webhook is genuine, and what happens when it isn't?**

Let the Claude PHP SDK verify it with `$client->beta->webhooks->unwrap()`. Pass the raw request body from `php://input` and the request headers from `getallheaders()`. The method checks the signature against `ANTHROPIC_WEBHOOK_SIGNING_KEY`. It then either returns the typed event or throws `Anthropic\Core\Exceptions\WebhookException`.

```php
use Anthropic\Core\Exceptions\WebhookException;

try {
    $event = $client->beta->webhooks->unwrap(
        file_get_contents('php://input'),
        getallheaders(),
    );
} catch (WebhookException $e) {
    // verification failed: do not process the request
}
```

Failure arrives as an exception and not as a return value, so catch `WebhookException` and act on `$event` only when `unwrap` returns.